# Slide decoration that Anthropic's pptx skill rules out

Anthropic's anthropics/skills repository on GitHub holds skills, which are folders of instructions, scripts and resources that Claude loads for specialized tasks. The pptx skill covers PowerPoint files, and part of its design guidance names visual habits that Claude is told to avoid.

Two of these prohibitions are absolute. The first is the accent line under a slide title. The skill calls such lines "a hallmark of AI-generated slides" and directs Claude to use whitespace or background color instead. The second is the decorative color bar or accent stripe, which the skill defines broadly. The ban covers header and footer bars that span the slide width, vertical sidebar stripes down one edge of the slide, thin stripes along one edge of a card or content block, and "single-side borders" on rectangles. In the skill's words, these "read as AI-generated filler." A card that needs to stand apart gets a subtle background tint, a drop shadow or an icon.

Color defaults receive similar treatment. If no background has been specified, the choice is white (`FFFFFF`) or the user's brand palette. Cream and beige warm neutrals such as `F5F5DC`, `FAF0E6`, `FAEBD7` and `FFF8E1` are not to be used as defaults. Blue is not a default either, because colors should reflect the specific topic of the deck.

The typography rules give titles their prominence through size. A title needs to be 36pt or larger to stand out from body text of 14-16pt, and it does not end with a period. Centering is reserved for titles, while paragraphs and lists are left-aligned.